The Meerko plugin for Claude includes a connector, itself named Meerko, that connects to api.meerko.ai. Alongside the connector come five components: find-leads, first-customers, pipeline, triage-replies and write-sequence. The marketplace listing says of each of the five that it uses the Meerko MCP (Model Context Protocol) server. Meerko is presented on that listing as an open-source engine for outbound email to B2B leads.